**Explicit breakpoints for Claude models served on `bedrock-runtime`**

To cache prompts through Amazon Bedrock's `bedrock-runtime` endpoint, a developer sets explicit cache breakpoints, because `cache_control` at the top level of the request returns a 400 there. This affects Claude Fable 5.2 and Claude Mythos 5.2, which Bedrock serves only on that endpoint. Apart from this endpoint rule, automatic prompt caching is GA (generally available) across Bedrock, Vertex AI, Microsoft Foundry, Claude Platform on AWS and the Claude API, as is prompt caching for 5 minutes or 1 hour.